A coding assistant on the Claude API has two tools: one reads issue comments posted by outside contributors, and the other opens source files for Claude to edit. The developer saw a comment containing markup in angle brackets and wanted to know how to pass such text along.

Third-party text should have its angle brackets escaped before it goes into a tool result: replace `<` with `&lt;` and `>` with `&gt;`. In Python:

```python
escaped = comment.replace("<", "&lt;").replace(">", "&gt;")
```

The exception is text that Claude must see exactly, such as source code that it edits. The comment tool should escape its text, and the file tool should skip the step. Escaping lowers the risk of prompt injection, where planted text tries to redirect Claude, but doesn't remove it. Both tools' output remains untrusted.